# On-call dialogue: every local session request fails at once

Two engineers are looking at a scheduled job that pulls local session transcripts (sessions run on users' machines) from the Claude Compliance API.

**Ines:** The whole batch came back 404, type `not_found_error`. Did all of these sessions expire overnight?

**Tomasz:** The type won't tell you. The local session endpoints have two 404 responses with that same type, and only the message separates them. What does it say?

**Ines:** `Local sessions are not available.` I expected `Local session not found.`

**Tomasz:** The one you expected is about a specific ID. The session and messages endpoints return it when the session never existed, sits outside the organizations our key can read, is under zero data retention, or has had all its activity age past the retention period of the organization that ran it. It never says which. Yours is different. Try the list.

**Ines:** `GET /v1/compliance/apps/sessions/local` gives the same message.

**Tomasz:** Then the endpoints themselves are unavailable to our parent organization. The session ID plays no part in that response.

**Ines:** Should I rotate the key or add a scope?

**Tomasz:** Neither would help. No customer-side key, scope, or setting changes it. It can be temporary, so leave the queued session IDs where they are and let the next scheduled run retry them.

**Ines:** And if tomorrow looks the same?

**Tomasz:** If it persists, we contact our Anthropic representative. Save the `request-id` response header from one of these calls now, because they need it included.